A pull-request review bot built on Claude is graded by another model that rates each comment's usefulness. Its maintainer makes a small edit, asking for a bold heading above each comment, and the score leaps further than in all earlier rounds combined.

With a model-as-judge grader (an LLM scoring the outputs), the `/claude-api hillclimb` workflow treats a gain larger than the change could plausibly cause as suspect first and good news second. A judge that is being gamed produces numbers indistinguishable from a real breakthrough until someone looks. The check is manual: pull a handful of the bot's comments, read them, show them to the person who owns the project, and ask whether the reviews got better or whether the judge is rewarding a surface pattern that the edit introduced, here the headings.